**`configs.bash` and `configs.edit`**

`bash` and `edit` are two of the tool configurations under `tools.agent_toolset_20260401.configs` in `anthropic_beta_bedrock_agent`, the Anthropic Terraform provider's data source for a Managed Agents agent on Amazon Bedrock. Both have the same pair of read-only attributes: `enabled`, a Boolean, and `permission_policy`, a nested object giving the permission policy for tool execution.

```
tools.agent_toolset_20260401.configs.bash.enabled
tools.agent_toolset_20260401.configs.bash.permission_policy
tools.agent_toolset_20260401.configs.edit.enabled
tools.agent_toolset_20260401.configs.edit.permission_policy
```